**`/etc/claude-desktop/managed-settings.json` with an unrecognized key and no connection**

`/etc/claude-desktop/managed-settings.json` is the managed settings file for Claude Desktop on Linux. A key in it that the installed version doesn't recognize turns off the settings from the in-app configuration window, the Enterprise Admin Console, or a bootstrap server, including the connection. This occurs when the file holds no other key, or holds only app-behavior keys, such as `disableAutoUpdates` or `egressProxyUrl`. Update the device before adding the key.